**`group_by[]` on Get Chat Project Usage**

`group_by[]` breaks project rows out by a dimension on the Claude API's beta Get Chat Project Usage endpoint (Claude Enterprise plan, `read:analytics` scope). `user_id` splits projects per member, and `rbac_group_id` splits them per RBAC group. An unsupported dimension returns 400, and the parameter accepts at most 100 entries. Grouped rows carry the requested dimension values as additional fields and paginate through `next_page` just as ungrouped responses do.

```
GET /v1/organizations/analytics/apps/chat/projects?group_by[]=user_id
```